# Handoff email: why the streaming prototype is in TypeScript

Hi Priya,

You asked why the calculator prototype lives in the TypeScript repository when our backend is Rust.

We wanted the Claude SDK tool runner, the beta helper that runs tools, handles the request/response cycle and manages conversation state. The Rust SDK doesn't include one, streaming or otherwise. Moving this feature to Rust would mean writing the manual loop, where our own code handles tool calls, tool results and conversation management.

The TypeScript version is short. `calculateSumTool` is the tool definition in the same file:

```typescript
const client = new Anthropic();
const runner = client.beta.messages.toolRunner({
  model: "claude-opus-5-6",
  max_tokens: 1024,
  messages: [{ role: "user", content: "What is 15 + 27?" }],
  tools: [calculateSumTool],
  stream: true
});

for await (const messageStream of runner) {
  for await (const event of messageStream) {
    console.log("event:", event);
  }
  console.log("message:", await messageStream.finalMessage());
}

console.log(await runner);
```

A few notes for when you edit it:

- Both loops are `for await`. The outer one iterates the runner, and the inner one iterates a single turn's events.
- `messageStream` is a `BetaMessageStream`. You get that type because `stream: true` is set in the options object.
- When you need the assembled message for a turn rather than its events, use `finalMessage()`, and keep the `await` in front of it. The Python SDK names the same thing `get_final_message()`, in case you see it in the data team's scripts.
- The closing line awaits the runner itself and logs the result.

If Rust becomes a hard requirement, budget time for the manual loop.

Best,
Daniel